**Reading the path: how Claude Enterprise user management URLs are organized**

One base URL, `https://api.anthropic.com/v1/organizations/`, sits in front of every Admin API call, and the segment after it identifies the resource. For managing people in a Claude Enterprise (claude.ai) organization there are five:

| Resource | Path segment |
| --- | --- |
| Members | `users` |
| Invites | `invites` |
| Groups | `rbac_groups` |
| Group members | `rbac_groups/{rbac_group_id}/members` |
| Custom roles | `rbac_roles` |

Groups show how method and path combine. A `POST` to the collection, `/v1/organizations/rbac_groups`, creates a group. A `POST` to one item, `/v1/organizations/rbac_groups/{rbac_group_id}`, renames it, and a `DELETE` on that item deletes it. Each of these writes requires an Enterprise Admin API key with the `write:rbac_groups` scope. A `GET` on the collection or the item returns groups along with the custom roles attached to each, and requires `read:rbac_groups`.

Custom roles break the pattern, since `rbac_roles` has `GET` endpoints only. A custom role is a set of permissions that reaches members through the groups it is attached to. Both the role and its attachment to a group are edited in claude.ai organization settings at https://claude.ai/admin-settings. A script can therefore create a group through the API, but giving that group a custom role is a step for an administrator in the settings.

Sharing the base URL does not make an endpoint reachable. Workspaces, API keys and rate limits are also part of the Admin API, yet only Claude Console (Claude Platform) organizations can use them; a Claude Enterprise organization cannot.